An operations lead with no developers on staff assumes that building a data dashboard with AI needs a dedicated coding tool and days of work. The experience of the International Rescue Committee (IRC), a Claude Enterprise customer, was different in its Burkina Faso pilot.

Kristy Crabtree, the IRC's global lead of technology for programs, said the team built its HTML dashboard for health facility data in the Claude chat. "We didn't even need Claude Code, that's the amazing thing," she told Anthropic. She added that once the base HTML file exists, making changes is a quick process that can be done with natural language. Anthropic's customer story on the IRC gives a figure of 20 minutes to create HTML dashboards in Claude.